**Every request in my app re-sends the same contract PDF to Claude. Is there a way to send it once and point at it afterwards? I'm using Python.**

Yes, the Claude Files API exists for this. Upload the PDF once, keep the `id` from the upload response, and pass that value as `file_id` in a content block of each Messages API request. The file's content doesn't travel with the request again:

```python
import anthropic

client = anthropic.Anthropic()
uploaded = client.files.upload(
    file=("document.pdf", open("/path/to/document.pdf", "rb"), "application/pdf"),
)
file_id = uploaded.id

response = client.messages.create(
    model="claude-opus-5-6",
    max_tokens=1024,
    messages=[{
        "role": "user",
        "content": [
            {"type": "text", "text": "Please summarize this document for me."},
            {"type": "document", "source": {"type": "file", "file_id": file_id}},
        ],
    }],
)
print(response)
```

Keep the ID on your server. Any API key with access to the workspace can access the file, so never accept a `file_id` from an end user.